**Which key can deny members' requests for a connector**

A script that refuses members' requests for a directory connector in a Claude Enterprise organization has to authenticate with an Admin API key, and that key needs the scope `write:connector_requests`. This is the accepted credential for `POST /v1/organizations/connector_requests/{directory_connector_id}/deny`, the Deny Connector Request endpoint in the Claude API's beta Connectors API. The script also sends the beta header `anthropic-beta: ce-connectors-2026-09-16`. The Connectors API is not offered to Claude Platform (Claude Console) organizations or to organizations that have HIPAA readiness enabled.